Before letting his department generate contract grids with Claude, a public company's general counsel, Amadou, asks what keeps an unsupported value from passing as settled fact.

The `tabular-review` skill in the corporate-legal plugin (Anthropic's claude-for-legal repository) lists output safeguards that address his question. Every output gets the work-product header, which is taken from the plugin config's `## Outputs` and placed as a top row. Every cell gets either a source citation or a flagged state. A citation is a verbatim quote with its location, and the states other than `answered` are `not_present`, `unclear` and `needs_review`. The summary explicitly says verification is required, and it counts those three states per column to show the verification workload.

Amadou can check any delivered grid against these points: a header at the top, a citation or flag in each cell, and the verification statement in the summary.